**Where does Claude get the header it puts on top of a contract summary for the business side?**

In the commercial-legal plugin of Anthropic's claude-for-legal GitHub repository, the stakeholder-summary skill turns a finished contract review into a short summary for a business owner. It tells Claude to prepend the work-product header defined in the plugin's configuration file, `~/.claude/plugins/config/claude-for-legal/commercial-legal/CLAUDE.md`, under the `## Outputs` heading. That header isn't one fixed string. It differs by user role, and the skill points to the `## Who's using this` heading for the role. The skill's template marks the spot with a placeholder:

```markdown
[WORK-PRODUCT HEADER — per plugin config ## Outputs]
```